To spare nonprofit staff from telling Claude where to look on every task, each skill in the Claude for Nonprofits plugin begins by reading a map of the organization's records. Claude creates the map by asking where things like policies, finances, grant files, and donor data are kept, and it offers to connect tools still out of its reach. The map is saved per person, provided memory is on. Anthropic labels this step "Map your organization."